**"Added marketplace: <name> (declared in user settings)" in Claude Code**

Seeing `Added marketplace: <name> (declared in user settings)` in your terminal means Claude Code registered a plugin marketplace you didn't have, just ahead of installing a plugin from it. The declaration goes to user settings even if the command included `--scope project`. That addition is subject to your organization's policy checks, exactly as `claude plugin marketplace add` would be. Had the same source been added earlier, the existing marketplace would have been reused. The line comes from the shell command `claude plugin install <plugin> --marketplace <source>`, available from Claude Code v2.1.292.